**User profile: step one of linking a customer**

A user profile is a record in your organization that stands for a customer. Creating it is the first step of linking in Linked billing (Claude Platform OAuth, beta). Make one for each Claude organization that will link, and skip the step for a customer who already has a profile. With the Anthropic Python SDK, pass a name and `reference_id`, your own ID for the customer:

```python
import anthropic

client = anthropic.Anthropic()

profile = client.user_profiles.create(
    name="Example Customer Inc.",
    external_user_details={"reference_id": "cust_2abc3def"},
)
```